**`schema_enforcement_failed` and `refusal`: one shared rule, one difference**

`schema_enforcement_failed` is a rare `stop_reason`, and under Resumable Messages (Claude API, beta) it requires two things when the response has no `available` resumption token: the client discards the response, and it doesn't run the response's tool calls. `refusal` shares the second requirement, so tool calls in a refused response aren't run either. For a refusal, the client then follows the rules for refusals and fallback, which describe how another model takes over a refused turn.